**How would my code even know that a Claude agent has "gone quiet"? I was about to wire up a wall-clock timer, but I'm curious what Anthropic's own sample watches for.**

Anthropic's sample counts steps. In the Claude Platform example "Reminding a quiet agent to send progress updates," the application keeps a tally of silent tool-calling steps, the ones in which Claude uses tools and stays silent. That tally is the signal that the agent has gone quiet, and the application uses it to remind the agent to report progress. The reminder takes the form of a turn-scoped system message asking Claude for an update. So you need two pieces in your loop: a counter for silent steps, and a message that goes out based on that count.